**A CI job's MCP server is rejected after a lockdown**

Grace owns a build pipeline that starts Claude Code with `--mcp-config` to attach an MCP server. After the administrator set `disableSideloadFlags` in managed settings, the flag is rejected. That setting refuses `--mcp-config` unless every MCP server in it is an in-process `type: "sdk"` entry.

There is an exception for named servers: the administrator can list the server's name in the `allowedMcpConfigFlagServers` setting, and Claude Code then accepts it through `--mcp-config`. A session with that server runs without `--plugin-dir` plugins.

The administrator should also note what `disableSideloadFlags` leaves open. It doesn't restrict `.mcp.json`, `claude mcp add`, or servers a local Agent SDK application adds with `setMcpServers()`, so it should be paired with the `allowedMcpServers` setting.